A client paying for improvements to a Claude-based ferry-timetable assistant stares at a table of rounds and replies, "So which one is ahead, and what happens now?" The table alone leaves both questions to the reader.

In the Claude API eval hill-climbing loop (`/claude-api hillclimb`), the per-round status table is followed by one line that states the best round so far and the next thing to try. The worked example has a round 1 that added a when-to-search rule (test 0.70) and a round 2 that set `effort=medium` (test 0.68, with lower latency and cost). Its closing line reads:

> Best so far: round 1 (test 0.70). Next: combine round-1 rule with `effort=medium` and re-check latency.

The line identifies the leader by its test score and proposes one concrete experiment, including what to measure again.